**Q: A colleague told me `sequencing-auditor` in the Oak National Academy plugin for Claude looks only at unit order and ignores what pupils should already know. Is she right?**

She is mistaken on the second half. The plugin's Claude marketplace listing says that `sequencing-auditor` audits a draft curriculum sequence against Oak's thread-graph of coherently sequenced units, and also against the prior knowledge statements that each unit records. Prior knowledge is therefore part of the audit, alongside Oak's ordering of units. The listing gives requests to audit or sanity-check as occasions for using `sequencing-auditor`. The plugin's `audit-sequence` component checks a draft plan against the same thread-graph and the same prior knowledge statements.